**Giving Claude the same context at every session start**

Two needs look similar in Claude Code. One is restoring details only after compaction, the summarizing that happens when the context window is full; a `SessionStart` hook with the matcher `compact` handles that. The other is supplying context each time a session starts, whether or not any compaction has occurred. For this second need, consider skipping the `SessionStart` hook and putting the context in CLAUDE.md instead.